**Collection expression works for `Messages` but not for `Content`?**

*I've written C# for years. With the Claude API C# SDK, `Messages = [ ... ]` builds fine, so I used the same bracket syntax for a user message's `Content` with a document and a question in it. The build broke. Is my language version too low?*

The target property is the issue. `Content` takes a `List<ContentBlockParam>` when a message holds blocks such as images, documents and text, and a bare `[...]` in that position gives compiler error CS9174. Keep the brackets on `Messages` and spell out the list type on `Content`:

```csharp
Messages =
[
    new UserMessageParam
    {
        Content = new List<ContentBlockParam>
        {
            new DocumentBlockParam { Source = new PlainTextSource("Trains leave hourly."), Title = "Timetable" },
            new TextBlockParam { Text = "How often do trains leave?" },
        },
    },
],
```

Add `using System.Collections.Generic;` for `List<T>`.